CSV Export is available on both reporting pages of the Claude Console. On the Usage page (platform.claude.com/usage), the export button downloads a CSV of the displayed usage data for further analysis or reporting. On the Cost page (platform.claude.com/cost), the export button downloads a CSV of the cost data for records or further analysis. Both pages are visible to users with the Developer, Billing, or Admin role.